`mcpScheduledTaskApprovalLifetimeDays` is the setting that decides how a user of Claude Desktop on 3P (19.56994.0 or later) approves file exchange between a scheduled task and a managed MCP server, a connector deployed by the organization. When the key is not set, the user asks Claude, in a task or a local Code session, to exchange a file with that server, and then approves. If `mcpPersistentAlwaysAllowEnabled` is `false`, this approval ends with the session, so runs that nobody attends exchange no files.